**Okay, so I can see a file in my session's file listing, which is great, but I'd love to have it on my own disk. What's the next step in the Claude PHP SDK?**

Pass the file's ID to `$client->beta->files->download()`, then write what it returns with PHP's `file_put_contents`. For a Managed Agents session, the ID comes from the listing scoped to that session, which uses the `managed-agents-2026-04-01` beta:

```php
$files = $client->beta->files->list(
    scopeID: 'sesn_abc123',
    betas: ['managed-agents-2026-04-01'],
);
$content = $client->beta->files->download($files->data[0]->id);
file_put_contents('output.txt', $content);
```

This example downloads the first file in `$files->data` and saves it as `output.txt`. To fetch another one, take the `id` of a different entry and choose your own local filename. The `download` call takes the file ID, not the session ID.